Claude in the PR review loop is a practice from Claude Academy's AI-native SDLC playbook in which Claude works on both sides of a pull request (PR). As a reviewer, it checks incoming PRs against the organization's policies. As an author, it addresses the review comments left on its own PRs. Each PR receives an identical set of review passes, and the findings are ranked by severity. Human reviewers then concentrate on two questions: whether the change does what the plan intended, and whether its risk is acceptable.